# Comparison: Four Notion Blocks That Organize Other Blocks

Several Notion block types matter mainly for the blocks nested under them, which the API calls children. The Notion API reference in the notion-api skill of Anthropic's claude-tag-plugins repository sets different rules for each.

| Block | Payload | Children | Rule to remember |
|---|---|---|---|
| `table` | `{table_width, has_column_header, has_row_header}` | `table_row` blocks | `table_width` cannot be changed after creation |
| `column_list` | `{children?}` | `column` blocks | Create with at least 2 columns, each with at least 1 child |
| `heading_1`, `heading_2`, `heading_3` | `{rich_text, color, is_toggleable}` | Allowed on toggleable headings | `is_toggleable` marks a toggleable heading |
| `synced_block` | `{synced_from: null \| {block_id}, children?}` | Optional | `null` is the original, `{block_id}` is a reference |

Tables and column lists both arrange content side by side, but they hold different things. A `table_row` has the payload `{cells: [[rich_text...], ...]}`, so each cell is rich text. There is one inner array per column, and the number of inner arrays must equal the table's `table_width`. In a `column_list`, the direct children are `column` blocks, and the content blocks go inside those columns.

Headings come in three levels with the same payload, and the toggleable ones can have children.

A `synced_block` differs from the other three because one block type plays two roles. The `synced_from` field tells them apart: it is `null` on the original, and it holds a `block_id` on a reference.